**`$client->models->list()` and `->retrieve()` (Claude PHP SDK)**

`$client->models->list()` and `$client->models->retrieve()` are the non-beta Models methods in the PHP SDK. Under Claude API version `2026-10-21` they have no `betas` parameter, and naming it throws `Error: Unknown named parameter $betas`. Use `$client->beta->models` for beta headers. Callers who pass arguments by position should note that `workspaceID` and `requestOptions` each sit one place earlier in both methods.

```php
// Before
$page = $client->models->list(betas: [$beta]);

// After
$page = $client->beta->models->list(betas: [$beta]);
```